**Worked example: answering a finance analyst's three questions about Claude spend on AWS**

A finance analyst sees new Claude charges after an engineering team moves to Claude Platform on AWS, the offering in which Anthropic runs Claude and AWS handles authentication, IAM access control, and billing integration. She sends the team lead three questions.

**"Where does the subscription live?"** The lead points her to AWS Marketplace, which is where the subscription and its billing are managed. AWS remains the invoicing party, as it was when the team used Amazon Bedrock, but the billing channel has changed from a native AWS service to AWS Marketplace. AWS commitment retirement stays the same after the move.

**"What rates apply?"** Pricing on this platform involves Claude Consumption Unit rates. The lead sends her Anthropic's Claude Platform on AWS pricing rather than the team's old Bedrock figures. He adds one warning: negotiated discounts and AWS Marketplace private offers do not carry over automatically between Bedrock and Claude Platform on AWS. Commercial terms for the new platform are arranged with the Anthropic account representative.

**"How do I see what was used?"** For this he opens the Claude Console at platform.claude.com, which displays usage, cost, and workspaces. The way in is through the AWS Console, so the sign-in starts there.

The analyst writes down the result as a short lookup:

| Question | Place to look |
| --- | --- |
| Subscription and billing management | AWS Marketplace |
| Claude Consumption Unit rates | Claude Platform on AWS pricing from Anthropic |
| Usage, cost, workspaces | Claude Console, entered through the AWS Console |
| Discounts and private offers | Anthropic account representative |